The Enterprise Admin Console, Anthropic's optional beta web console for managing Claude Desktop on third-party clouds, takes two steps to start using. The admin first asks their Anthropic representative, and then signs in at claude.ai/admin-settings. Anthropic gave these instructions on September 8, 2026, noting that the console is available once it sets up an organization for the deployment.